**What to strip from logs when your connector exchanges files with Claude**

A signed file URL works for anyone who holds it until it expires, which includes a person who reads it in a log. When your MCP server sends or receives files through Claude, check your logs, your traces, and your error reports, and keep the URLs and headers of targets out of all three. Targets are the response objects that say where one file goes or comes from. Do the same for form fields, inline file data, and the `requestState` of an upload. This is one of the target rules for the experimental extension `io.modelcontextprotocol/files`.